# Types in the Zoom Contact Center Android SDK

The Zoom plugin is a Claude plugin for planning, building and debugging Zoom integrations. It sits in the partner-built folder of the GitHub repository anthropics/knowledge-work-plugins. Its contact-center skill includes an Android reference map, a short index of the names found in the Zoom Contact Center Android SDK. The map gives https://marketplacefront.zoom.us/sdk/contact/android/index.html as its primary reference.

The map sorts the SDK's types into three families: core types, listener types and enums.

Seven names make up the core types. They are `ZoomCCInterface`, `ZoomCCItem`, `ZoomCCContext`, `ZoomCCService`, `ZoomCCChatService`, `ZoomCCVideoService` and `ZoomCCScheduledCallbackService`. All seven begin with the prefix `ZoomCC`, and four of them end in `Service`.

The listener family is smaller, with three members: `ZoomCCServiceListener`, `ZoomCCChatListener` and `ZoomCCVideoListener`. These also carry the `ZoomCC` prefix, and each ends in `Listener`.

Five enums, meaning types with a set of named values, complete the list: `ZoomCCIInterfaceType`, `ClientEvent`, `IMStatus`, `CCServerType` and `VideoPreviewOption`. The shared prefix does not carry through this family, because only the first enum starts with `ZoomCC`. That first name also has an unusual spelling. The map writes `ZoomCCIInterfaceType` with a double I after `ZoomCC`, whereas the core type `ZoomCCInterface` has a single I in the same position.

Counted together, the Android reference map names fifteen types: seven core types, three listeners and five enums.